**`SKILL.md` in the anthropics/commerce-agents reference agents**

`SKILL.md` is the file that makes a directory a skill in the reference agents of anthropics/commerce-agents. It opens with frontmatter holding `name` and `description`, and the body follows:

```markdown
---
name: ...
description: ...
---

(body)
```

The function `parse_skill_md` in `commerce_common/skills.py` reads this file. The `description` field names the class of request that the skill serves and contains no sample utterances.